# Configuration review: a Microsoft Foundry rollout of Claude Desktop on 3P

An administrator proposes these managed-configuration values for Claude Desktop on third-party (3P), with Microsoft Foundry as the inference provider and no Enterprise Admin Console. The change is titled "Stop all traffic to Anthropic."

| Key | Proposed value |
| - | - |
| `disableEssentialTelemetry` | `true` |
| `modelCatalogEnabled` | `true` |
| `skipWebFetchPreflight` | `false` |

**`disableEssentialTelemetry`: correct, but narrow.** The value `true` turns off crash, error, and performance reporting. That channel carries diagnostic metadata, and prompt or response content is never part of it. Product analytics are a different category with their own key, `disableNonessentialTelemetry`.

**`modelCatalogEnabled`: wrong direction.** Most keys in this group stop a connection when they are `true`, but this one stops it at `false`. The request fetches the signed model catalog that labels the model picker. An alternative is to set `modelCatalogUrl` to a mirror inside the network. Both options are open here because this rollout doesn't use the Enterprise Admin Console, which has neither key.

**`skipWebFetchPreflight`: the check stays on.** In Code sessions, Claude Code sends the hostname of each page to `api.anthropic.com` before fetching it. Changing the value to `true` ends the check, and so does adding `WebFetch` to `disabledBuiltinTools`.

**The title: inaccurate for this provider.** On Microsoft Foundry, Anthropic operates the Claude models and handles conversation data as an independent processor for Microsoft. These keys affect the app's telemetry, update, and non-essential service connections, and they don't alter what the provider does with conversations. Conversation content would reach Anthropic-operated infrastructure even with every key set, as it also would on the Claude API, Claude Platform on AWS, and Claude Models on Google Cloud (Anthropic managed).